**When Claude Code uploads the system prompt, tool definitions and model parameters with feedback**

A user's `CLAUDE.md` instructions can be part of what Claude Code uploads with feedback, because they are included in the system prompt. From version 2.1.224, the last request's system prompt, tool definitions and model parameters are sent along if the user consents. Redaction of secrets continues unchanged, and these model settings are discarded first when the upload is too big. The upload in question is the feedback-survey transcript share.